A domain owner who uses the domain for email may want to know whether pointing it at a Linktree or a Google Doc will interrupt that email. WeInc's answer, in its Claude marketplace listing, is "Email on the domain keeps working." The claim is WeInc's and applies to domains pointed somewhere through its Claude plugin, Domain for Anything by WeInc.